A bird-sighting app labels user notes with Claude, and its developer wrapped the call in a retry loop after errors appeared. The retries never succeed. The config file pins `claude-opus-4-1-20250805`.

Retrying cannot help, because Claude Opus 4.1 was retired on August 5, 2026, and from then on all Claude API requests to that model returned an error. Anthropic recommended upgrading to Claude Opus 5, which means changing the model ID:

```json
"model": "claude-opus-5"
```

Claude Opus 5 has thinking on by default, so the developer reruns the labeling tests after the swap.

An ornithologist who partners with the app wants to keep studying the older model's labels for a paper. For that case there is a separate route: researchers could request ongoing access to Claude Opus 4.1 through the External Researcher Access Program.